Floot's workflow, as its Claude marketplace listing describes it, begins with the user describing the app they want. Claude then writes the code inside a Floot project and puts the result online as a web app. That web app gets its own address. Floot is a plugin for building and hosting websites and mobile apps from Claude.